**Where a district admin controls Claude for Teachers**

District technology leaders who run Claude for staff need to decide who is a member, how people sign in, and which features, models, and connectors are available. When a US K-12 school or district sets up Claude for Teachers for its educators, it receives the standard admin controls of Claude Enterprise for this work. Every one of them sits in the same place, which is called Organization settings. Anthropic's Help Center covers these controls further in the Admin management collection and in the article "What is the Enterprise plan?"